A wealth manager has a review with a business owner who never completed a financial plan with the firm. She worries that an automatically prepared summary might print a zero chance of success, which would read as alarming, or drop the line so that nobody notices the plan is missing.

The pre-meeting template in Anthropic's Claude for Financial Advisors plugin, which lays out the `/pre-meeting` client review prep document, rules out both outcomes. Its plan snapshot normally shows net worth, probability of success and goals from the planning platform. When a household has no plan on file, the snapshot shows net worth only, and the other two fields read "not applicable — no plan on file". The template says they are never shown as 0% and never left out, so the business owner's prep states plainly that no plan exists.